Cowork tasks that run only on your computer are excluded when a personal Claude account migrates to a Team or Enterprise organization. Each such task shows a banner saying it runs only on your computer. These tasks and the folders you've connected remain on the machine but don't move, so copy anything you want to keep. Claude Code cloud sessions, whether from the web, scheduled tasks, or mobile, are also left out of the migration.